**Sorting support tickets into fixed fields**

A triage job reads each support ticket and needs the same fields back every time, say a category and a priority, so that the next step can process them. The developer describes that shape as a JSON schema and supplies it, and Claude's response is made to follow it. On Claude Platform, the feature for this is structured outputs.